**`--sparse` and `sparsePaths`**

The `--sparse` option, used when adding a plugin marketplace to Claude Code, and the `sparsePaths` field, set on a marketplace source (the object that says where the marketplace is fetched from), both restrict the checkout. Claude Code checks out only the directories named there and fetches no git submodule. Versions before v2.1.295 behave the same way as v2.1.295 and later in this respect.